**I placed exactly one cache breakpoint, yet the Claude API is writing to cache somewhere else in requests that use a server tool. Bug on my end?**

Probably not. When a request already uses prompt caching, server tools such as web search automatically add a cache write after the tool results, with a 5-minute TTL (time to live). You didn't put a `cache_control` marker there, but the write is expected behavior and does not invalidate your cached prefix. To check whether this explains what you see, look at `usage.cache_creation`, which divides `cache_creation_input_tokens` into `ephemeral_5m_input_tokens` and `ephemeral_1h_input_tokens`. The automatic writes are counted under the 5-minute field.